An auction site's TypeScript event consumer ends its `switch` statements with `throw new Error("unreachable")`. The developer listed every policy name and reason he had seen from the listing agent, and treats anything else as a bug.

A client that processes Claude Managed Agents tool-use events should tolerate an `evaluation.type` or a `reason_code` that it doesn't recognize. `evaluation.type` names the permission policy that produced an outcome, and `reason_code` accompanies `ask` and `deny` outcomes under `auto`. An unfamiliar value can be logged while processing continues from the top-level `evaluated_permission`:

```typescript
function describe(event: any): string {
  switch (event.evaluation?.type) {
    case "always_allow":
    case "always_ask":
    case "auto":
    case undefined:
      break;
    default:
      console.log("unrecognized evaluation.type", event.evaluation.type);
  }
  return event.evaluated_permission ?? "absent";
}
```

A `switch` on `reason_code` needs the same kind of default branch after `high_risk` and `indeterminate`.